**For an audit trail I record which agent version did each piece of work. Some threads in a workflow run give me nothing to record. Why?**

Those threads run inline agents. In Claude Managed Agents (beta), a workflow is a program that an agent writes to run other agents, and it can define those agents itself. The thread of such an agent has an `agent` field (`Agent` in C# and Go) with `type` `inline`, and it carries neither an `id` nor a `version`.

You do get both values when the thread runs an agent that you put in the `predefined_agents` list of `workflows`, inside the `multiagent` block. A subagent that you listed also shows its `id` and `version` on its thread. Your audit code should check for `type` `inline` before it reads either value.